**Q: IT controls our plugins and hasn't approved the Sales plugin yet. I assume that means I can't do call prep in Cowork until they do?**

You don't have to wait. The Sales plugin is optional for call prep in Claude Cowork. If your admin manages plugins and the Sales plugin isn't available to you yet, skip that step and write a plain prompt instead. A request that names your sources and asks for the deal status, what the buyer cares about, the asks to make on the call and the likely objections with responses works without the plugin. What the plugin adds is the prebuilt `/call-prep` skill and other deal-cycle skills as a starting point.